**Q: I'd love to know which companies a local agency is already paying. Is there a way to see that in Civic IQ without upgrading?**

Civic IQ has that data, but it sits in the paid plans. The feature is called vendor spend, and Civic IQ's listing in the Claude marketplace describes it as "which vendors agencies pay, and for what, line by line." So the data shows both who gets paid and what the payment is for. The free plan covers RFP (request for proposals) search, signal search and limited contact lookups, and vendor spend is not among those. Civic IQ serves companies selling to US state and local government, and either kind of plan requires a Civic IQ account.